**`/resume` in a Claude Desktop SSH session says "Your organization's settings don't allow resuming sessions from this host or folder." Which settings does it mean?**

When the list of saved sessions fails to load with that message, an administrator should check three things:

- `sshHostAllowlist`, the device's list of permitted SSH hosts, allows the host. It needs the `HostName` that the device's `~/.ssh/config` resolves the host to, because an entry that lists only an alias doesn't allow the host.
- `allowedWorkspaceFolders`, the setting that restricts workspace folders, allows the folder.
- The credential kind in use works on a remote host.